**Once Claude names a cause for a breakdown, I assume it goes into the production report as the cause. Correct?**

Not as an established one. In the breakdown-diagnosis skill of Anthropic's Claude for Manufacturing plugin, the diagnosis stays advisory until a technician confirms it. The downtime record that the skill emits carries that state explicitly, so the production report cannot present an unconfirmed cause as established. A similar limit applies to the preventive maintenance (PM) adjustment, the interval or procedure change that the skill proposes after a diagnosis. It is a draft for the maintenance planner, who owns that schedule.